**Which TypeScript SDK release first supported a given Claude model**

Someone moving to `claude-opus-5` will find its support in the Anthropic TypeScript SDK starting at 0.115.0 (2026-07-24). For `claude-sonnet-5`, the release was 0.108.0 (2026-06-30). Both `claude-mythos-5` and `claude-fable-5` came in 0.103.0 (2026-06-09). The two earlier Opus models arrived in the spring: `claude-opus-4-8` in 0.100.0 (2026-05-28) and `claude-opus-4-7` in 0.90.0 (2026-04-16). The deprecation of Sonnet and Opus 4 was recorded two days before that last release, in 0.89.0 (2026-04-14).